**Worked example: four developers start Claude Code on Amazon Bedrock**

On launch, Claude Code checks whether the AWS account can use the models it plans to run. The result turns on whether a model version is pinned, meaning an alias such as `opus` has been tied to an exact Bedrock model ID.

**Mara has an older pin.** Her shell sets:

```bash
export ANTHROPIC_DEFAULT_OPUS_MODEL='us.anthropic.claude-opus-4-8'
```

Her account can invoke the newer Opus version under the same `us.` prefix, so Claude Code asks whether to update the pin. She accepts. Claude Code saves the new model ID in her user settings file and restarts. The prompt depends on the matching prefix, so someone pinned under `eu.` would see it if the newer version were invocable under `eu.`.

**Dev has no pin, and his account lacks the default Opus model.** Claude Code displays a notice and runs that session on an earlier Opus version. To get rid of the notice, Dev can either enable the model it names or pin a version of that model.

**Ines has no pin, and no Opus version is available in her account.** She also gets a notice, and her session falls to a Sonnet model.

**Tomas has no pin and no quota for the default model.** His requests can fail, and they can keep failing until he raises the quota or pins a model version.

Only Mara was offered a lasting change. The fallbacks for Dev and Ines applied to their sessions alone.